**Which prompts lead to a todo list**

A one-step or very short request to an Agent SDK agent may produce no todos at all, so a progress display can stay empty. Work with three or more distinct actions usually does produce them, as do prompts listing several items, longer operations where tracking progress helps, and prompts that ask outright for todos. All of this assumes the session has Claude Code's task-tracking tools, such as `TaskCreate`. Claude Opus 4.7, Claude Sonnet 4.6, Claude Haiku 4.5 and earlier models have them by default, while other models need the session opted in.